**How `drop_block_probe.py` stores validation errors**

`drop_block_probe.py`, the first-party Claude API probe for preserved thinking on models like Claude Fable 5.2, trims most errors before writing them to its `--json` output. Any error other than a 400 from the conversation check itself keeps only its type and field path. The reason is that API validation messages can echo values from the request. The terminal still shows the complete text while the probe runs.